**Choosing which External Key the Claude API validates**

To pick the External Key that should be tested against the customer's KMS (key management service), a caller places that key's ID in the URL, between `/v1/organizations/external_keys/` and `/validate`. The ID is a string with a `maxLength` of 2048. On the Claude API's Validate External Key endpoint this value is the `external_key_id` path parameter, and the endpoint has no other path parameters.